**Profitability and leverage ratios in a three-statement model**

Anthropic's anthropics/financial-services repository includes a skill named 3-statement-model, part of the model-builder plugin, that defines ratios Claude can add to a financial model template. Margin analysis appears on the Income Statement tab and credit analysis on the Balance Sheet tab. Both are conditional: the skill has Claude perform them only when the user prompts for them or the template explicitly requires them, and skip them otherwise.

A margin divides a profit line by Revenue, and the skill uses four of them to track operational efficiency and enable peer comparison. Gross Margin, Gross Profit / Revenue, measures pricing power and production efficiency. EBITDA Margin divides earnings before interest, taxes, depreciation and amortization by Revenue and reflects core operating profitability. EBIT Margin shows operating profitability after depreciation and amortization (D&A), and Net Income Margin shows bottom-line profitability. Each percentage is displayed directly below the profit line it derives from.

Among the credit metrics, three set debt or interest against earnings. The leverage multiple is Total Debt / LTM EBITDA, where LTM means last twelve months. Net Debt / EBITDA, which is leverage net of cash, is (Total Debt - Cash) / LTM EBITDA. Interest Coverage is EBITDA / Interest Expense and measures the ability to service debt.

Two further ratios compare debt with equity, and they differ in the denominator. Debt / Total Cap is Total Debt / (Total Debt + Equity) and describes capital structure. Debt / Equity is Total Debt / Total Equity and describes financial leverage.